On Dec 14, 2026, Anthropic's enterprise announcements, which report on how enterprises and partners adopt and build with Claude, carried news of a program for resellers. The program belongs to the same partner network that HCLTech was reported on Oct 21, 2026 to have joined as a Global Premier partner. It is the reseller program for the Claude Partner Network.